**Which PHP exception matches each Claude API status**

A PHP developer who knows the HTTP status of a Claude API failure can look up the Anthropic PHP SDK class to catch:

| Status | Class |
| --- | --- |
| 400 | `BadRequestException` |
| 401 | `AuthenticationException` |
| 403 | `PermissionDeniedException` |
| 404 | `NotFoundException` |
| 409 | `ConflictException` |
| 413 | `ContentTooLargeException` |
| 422 | `UnprocessableEntityException` |
| 429 | `RateLimitException` |
| 504 | `GatewayTimeoutException` |
| 529 | `OverloadedException` |
| Every 5xx, such as 500, 504 and 529 | `InternalServerException` |

The namespace for each class listed is `Anthropic\Core\Exceptions`.